A market analyst has been handed a web address and a token by a colleague. She wants to ask the hosted research agent her first question from the terminal.

The research agent from Anthropic's claude-cookbooks repository, deployed on Modal, takes a POST to `$MODAL_URL/sessions/{session_id}/messages`. The request carries the headers `Authorization: Bearer $MODAL_TOKEN` and `Content-Type: application/json`, plus a JSON body with a `prompt` field. The cookbook's example uses the session ID `demo-1`:

```bash
curl -N -X POST "$MODAL_URL/sessions/demo-1/messages" \
  -H "Authorization: Bearer $MODAL_TOKEN" \
  -H 'Content-Type: application/json' \
  -d '{"prompt":"What are the latest AI agent trends?"}'
```

The bearer token is needed because the tunnel URL is public. The reply arrives as a `text/event-stream` holding only the new turn's events. The server resumes the session if it exists and creates it if not.